Hourly scheduled deployments in Claude Managed Agents (beta header `managed-agents-2026-04-01`) create a session once an hour, though not necessarily on the listed minute. Firing is jittered to distribute load, and at a 60-minute interval the delay can reach 9 minutes. A run shown in `upcoming_runs_at`, the list of next fire times, for 14:00 may therefore start as late as 14:09. Downstream deadlines should not assume the listed timestamp.